Priya runs support operations for a furniture retailer. She wants her engineering team to set up a Claude-based assistant programmatically, and later to check which assistants already exist so nobody builds a duplicate. Anthropic's beta Agents API, part of the Claude API reference, handles both jobs on the same path. The HTTP method decides which action happens.

```
POST /v1/agents    Create Agent
GET  /v1/agents    List Agents
```

To make a new agent, her team sends a `POST` request to `/v1/agents`. To see the agents that exist, they send a `GET` request to that same `/v1/agents` path. Neither route includes an agent ID in the URL, because both work on the collection of agents and not on one particular agent. The Agents API is in beta.